`classify_inline_comments`, Claude Code Action's inline comment classification, currently works only when `anthropic_api_key` is provided. A workflow that authenticates with Workload Identity Federation, which replaces the API key with a short-lived Anthropic access token obtained from the GitHub OIDC token, skips the classification. In that case unconfirmed inline comments are posted directly.